A user who says "quick question", "can we do X" or "is this a problem" is asking for the kind of short answer that comes up in Slack. Product Legal, a Claude marketplace plugin, answers quickly by matching the question's pattern to the risk calibration it learned from that user in the cold-start interview. These phrases invoke the skill called `is-this-a-problem`.